### Turning effort down on a finished prompt

*Chatty question, sorry. Our Claude summarizer prompt is finally great, and I'd love to drop the Messages API effort setting a notch to save money. The prompt text stays identical, so what could break?*

Quality could. Your winning prompt was selected at the earlier effort level, and a prompt tuned while the model was thinking richly may not hold up with less thinking. The direct interaction between prompt and effort has not been measured, so treat this as an open risk, neither a certain loss nor a safe bet. An eval-driven cost-reduction search insures against it by making its last effort re-sample a joint confirm: model, prompt and effort tested together at n>=3, against pass criteria registered in advance.